Telling the app about the pool and the client

Luis, the device administrator for a construction group, has a workforce pool in Google Cloud and a public OAuth client registered in the company's identity provider (IdP). What remains is letting Claude Desktop on 3P know about both, so site managers can sign in with their corporate identity and use Claude models on Google Cloud's Agent Platform (formerly Vertex AI).

In-app Workforce Identity sign-in takes two keys in the managed configuration. `inferenceVertexWorkforceAudience` holds the audience of the workforce pool's provider, in this form, with `POOL` and `PROVIDER` replaced by his own values:

```
//iam.googleapis.com/locations/global/workforcePools/POOL/providers/PROVIDER
```

`inferenceVertexWorkforceOidc` describes the OIDC client that he registered in the IdP. After Luis distributes the configuration, the app shows a **Sign in with Google Cloud** page on first launch.